# How to offer tools in an MCP sampling request

An MCP (Model Context Protocol) server that sends `sampling/createMessage`, the request that asks a client to sample an LLM, can let the model call tools during generation. These steps follow protocol version 2026-07-28, which deprecates sampling (SEP-2577) while keeping it in the specification for at least twelve months.

**1. Check the client's capabilities.** Confirm that the client declares `ClientCapabilities.sampling.tools`. Without that declaration, the client MUST answer with an error if your params contain `tools`, and the same rule covers `toolChoice`.

**2. Define each tool.** The optional `tools` field is an array of `Tool` objects that the model may use. Give each definition a `name`, a `description` and an `inputSchema`:

```json
{
  "messages": [
    {
      "role": "user",
      "content": { "type": "text", "text": "What's the weather like in Paris and London?" }
    }
  ],
  "tools": [
    {
      "name": "get_weather",
      "description": "Get current weather for a city",
      "inputSchema": {
        "type": "object",
        "properties": { "city": { "type": "string" } },
        "required": ["city"]
      }
    }
  ],
  "toolChoice": { "mode": "auto" },
  "maxTokens": 1000
}
```

**3. Set `toolChoice` or leave it out.** This optional field controls how the model uses tools. Its default is `{ mode: "auto" }`, so the line in the params above only spells out the default.

**4. Return results in a follow-up request.** Send a new `sampling/createMessage` whose `messages` array starts with the original user message. Add an `assistant` message holding the `tool_use` blocks (each with `id`, `name` and `input`), then a `user` message holding `tool_result` blocks. Set each result's `toolUseId` to the `id` of the call it answers, for example `call_abc123`. Several calls can share one message, as can several results, and the specification's follow-up example includes `tools` again.